**I've never written an agent before and the Claude Cookbook's agent SDK tutorials look a bit intimidating. Which one covers the basics?**

Begin with Notebook 00, the Research Agent. In the three-part series as it stood on September 12, 2025, that notebook teaches the core fundamentals of the SDK, which in Python is the `claude_agent_sdk` package and which the notebooks call the Claude Code SDK. You work with `query()` and `ClaudeSDKClient`, learn basic tool usage with the WebSearch and Read tools, and practice simple agent loops and conversation management.

What you learn there carries forward. Notebook 02 (Observability Agent), for instance, runs its GitHub-monitoring agent through `ClaudeSDKClient`. The finished research agent is in the `research_agent/` directory.